Setting up software for a regional nonprofit falls to Hannah, its IT volunteer. She opens the configuration of the productivity plugin in anthropics/knowledge-work-plugins, sees that certain tool connections are already set up, and notices that one application her colleagues rely on is not among them. Does that rule the plugin out?

It does not, provided that the application has an MCP server, the kind of server through which the plugin's tools are connected. The plugin's `.mcp.json` file pre-configures specific MCP servers, but any MCP server in the same category works. The reason is that the plugin describes its workflows by category, such as chat or knowledge base, rather than by product. Hannah can treat the servers in `.mcp.json` as the ones supplied in advance, and connect a different MCP server from the same category for her colleagues' application.